**`#each_message` (Anthropic Ruby SDK, beta tool runner)**

`#each_message` is a method of the runner returned by `client.beta.messages.tool_runner`, the Anthropic Ruby SDK's beta helper that runs tools and continues the conversation on its own. It passes each message to your block after Claude responds. That makes it a good place to filter content or trigger actions. The example picks out the text blocks and prints the first one:

```ruby
runner.each_message do |message|
  text_blocks = message.content.grep(Anthropic::Models::Beta::BetaTextBlock)
  puts "Claude says: #{text_blocks.first&.text}" unless text_blocks.empty?
end
```